User message prompting for parallel tool calls in the Claude API rewrites a request so that Claude is more likely to call several tools in one response. A combined request replaces an afterthought, or the message asks outright:

```text
Instead of:
"What's the weather in Paris? Also check London."

Use:
"Check the weather in Paris and London simultaneously."

Or be explicit:
"Please use parallel tool calls to get the weather for Paris, London, and Tokyo at the same time."
```